The mcp-builder skill in Anthropic's anthropics/skills repository lists several Python conventions for MCP server code. Error handling should use specific exception types such as `httpx.HTTPStatusError`, not generic `Exception`. Resources that need cleanup should be opened with `async with`. Imports should be grouped as standard library, third-party and local. Module-level constants should be written in UPPER_CASE. A constant and an async context manager look like this:

```python
API_BASE_URL = "https://api.example.com/v1"

async def _make_api_request(endpoint: str, method: str = "GET", **kwargs) -> dict:
    async with httpx.AsyncClient() as client:
        response = await client.request(
            method,
            f"{API_BASE_URL}/{endpoint}",
            timeout=30.0,
            **kwargs
        )
        response.raise_for_status()
        return response.json()
```